**Q: I'm new to Anthropic's Compliance API. What does the "Apps" part of it cover, and where do its endpoints live?**

A: Every endpoint in the Apps section of the Compliance API sits under the path prefix `/v1/compliance/apps`. The section covers chats, files referenced in chat messages, files that the assistant created via tool use (Claude-generated files), projects, project documents, artifacts, local sessions, remote sessions and Code Artifacts. The next path segment identifies the resource family:

```
/v1/compliance/apps/chats
/v1/compliance/apps/projects
/v1/compliance/apps/artifacts/{artifact_version_id}
/v1/compliance/apps/sessions/local
/v1/compliance/apps/sessions/remote
/v1/compliance/apps/code/artifacts
```

Chat files and Claude-generated files are nested under `chats`, and project documents are nested under `projects`. The endpoints use `GET` for listing, reading and downloading, and `DELETE` for removal.